`pause_turn` responses from the Claude API are resumable. When a turn using server tools, the tools Anthropic executes, returns `stop_reason: "pause_turn"`, the application re-sends the conversation, and the paused response must be part of what it sends. With that response included, the model continues where it left off in the work that the server-side loop's iteration limit interrupted.